# Below-level scaffolds in the k12-lesson-differentiation math rules

Anthropic's `k12-lesson-differentiation` skill, one of the agent skills included with Claude for Teachers, adapts an existing lesson into Below, At and Above tiers. Its math reference describes each tier's starting point with the CRA sequence: Concrete, Representational, Abstract. Below-tier students start at Concrete, with a manipulative or physical model, and move to Representational, a diagram or visual model. At-tier students go from Representational to Abstract (symbolic, numeric). Above-tier students go from Abstract to Connection, meaning generalization, structural insight or a forward standard.

Rule R4 governs the supports that Below-tier students receive: "Scaffolds support thinking without revealing answers." Claude is told never to write answer-revealing hints and never to use keyword strategies. A hint such as "Look for 'together' — that means combining" is ruled out because it undermines standards that test against shortcuts.

Three more practices are listed as failure modes: teaching the algorithm before students have conceptual understanding, supplying a pre-filled template with only the answer left blank, and offering multiple-choice when the original task calls for open production.

Five kinds of scaffold are acceptable. A sentence support gives a frame such as "I know ____ and ____. The part I don't know is ____." A visual organizer is matched to the mathematical concept. A manipulative or concrete prompt bridges to the abstract task, in line with the CRA entry point. A word bank supplies vocabulary, though it may not be used for choosing the answer. Reduced complexity is allowed with an explicit transfer step: "Try with these first, then apply to the original problem."